A cryptography researcher has watched several rounds of an automated attempt pass, and the argument is still missing a single lemma. He wants to know whether the effort will start to concentrate on that gap.

The siege skill of Anthropic's math-proof plugin for Claude Code escalates at round `ESC_ROUND`, which is 4 unless the invoking message overrides it. From that round on, if no complete proof or disproof is in hand, a round may hold up to `WAVE_DEEP` questions, in place of the earlier cap of `WAVE`. These questions go to higher-effort workers, the `math-proof-worker-deep` subagents. All but at most two of the questions aim at the one statement still missing from the proof, which puts most of each later round on the researcher's missing lemma.